A `404` from a request that deletes an RBAC Group's Claude Code managed settings can come from access to the beta itself. The Claude Code Managed Settings API, which is in beta and open only to Claude Enterprise organizations, answers `404` when the organization has not been enabled for the beta, and also when the request lacks the required beta header. On each call to `DELETE /v1/organizations/claude_code/managed_settings/rbac_groups/{rbac_group_id}`, that header is `anthropic-beta`, with the value `ce-claude-code-managed-settings-2026-10-06`.